**Checklist: the first call from a new Compliance API integration**

A freshly issued key does not always succeed on its first request to the Claude Compliance API. Work through these checks when the response is not a 2xx.

1. **Capture the whole response.** Errors use the standard Claude API format: a non-2xx status, a JSON body whose `error` object holds `type` and `message`, and a `request-id` response header. Save that header value, because it belongs in any escalation to support.

2. **Is the status 400 with this message?**

```text
Compliance API is not enabled for this organization
```

The type is `invalid_request_error`, and the key itself is valid. The Compliance API has not been enabled for the organization or parent organization that the key belongs to. Enable it, then send the request again.

3. **Is the status 401 Unauthorized?** The server does not recognize the key, or the key has been deactivated or has expired. Re-enable or replace it before resending.

4. **Is the status 403 Forbidden?** Either a scope is missing or the key is the wrong type. A missing scope looks like this:

```json
{
  "error": {
    "type": "permission_error",
    "message": "Missing required scopes. Got: ['read:compliance_activities'] Needed one of: ['read:compliance_user_data', 'read:org_audit']"
  }
}
```

The list after `Got` shows what the key carries, and the list after `Needed one of` shows the scopes that would be accepted. Create a key that carries one of them, or switch to the right key type. If the failed call was a project or file delete, the 403 may instead be a delete refused by organization settings.

None of the failures in steps 2 to 4 should be retried unchanged.